**`SDKHookStartedMessage` and `SDKHookProgressMessage`**

`SDKHookStartedMessage` is emitted by the TypeScript Agent SDK when a hook begins executing, and `SDKHookProgressMessage` is emitted while a hook is running. Both are `type: "system"` messages, with the subtypes `"hook_started"` and `"hook_progress"`. They share `hook_id`, `hook_name` and `hook_event`. Only the progress message has the `stdout`, `stderr` and `output` strings.

```typescript
type SDKHookProgressMessage = {
  type: "system";
  subtype: "hook_progress";
  hook_id: string;
  hook_name: string;
  hook_event: string;
  stdout: string;
  stderr: string;
  output: string;
  uuid: UUID;
  session_id: string;
};
```